The Google Cloud project is the boundary between Enterprise Frontier Safeguards (EFS) traffic and other traffic on Claude Models on Google Cloud (Google managed). EFS is a beta feature that stores retained prompts and responses in a bucket in the platform's own project. Claude Platform draws the boundary differently: there, a workspace separates EFS traffic from the rest. Many EFS instructions are written for Claude Platform, so a platform on Google Cloud should keep in mind that its project does the separating.